An in-house lawyer at a logistics company has a quick verdict ready and plans to paste it into a ticket that dozens of engineers and designers read. He wonders whether the text should be marked in some way first.

The `is-this-a-problem` triage skill, part of the product-legal plugin in Anthropic's `claude-for-legal` repository, regards its Slack replies as internal legal advice. When a reply is being pasted into a ticket, document or channel broadly shared with non-legal people, it tells Claude to prepend the work-product header:

```
[WORK-PRODUCT HEADER — per plugin config ## Outputs]
```

That line is a placeholder. The wording comes from `## Outputs` in `~/.claude/plugins/config/claude-for-legal/product-legal/CLAUDE.md` and differs by user role, as set under `## Who's using this`. The skill's separate destination check warns that public channels and company-wide lists waive privilege, so Claude should flag such destinations rather than silently apply a header.